Before showing its "generate report" screen, a construction-site inspection app wants to know whether the contractor's Claude organization is still connected. The developer has the contractor's user profile ID stored and needs the right request.

Claude Platform OAuth linked billing (beta) checks this with `GET /v1/user_profiles/{id}`. The call needs the customer's user profile ID (`uprof_…`) in the path, the app's client ID in the `oauth_app_id` query parameter, the `user-profiles-search-2026-08-30` beta header, and authentication as the app's operator service account. The Anthropic SDK doesn't send `oauth_app_id`, so the back end calls the endpoint directly over HTTP:

```bash
curl "https://api.anthropic.com/v1/user_profiles/uprof_01HV9Z?oauth_app_id=clid_01ABcDeFgHiJkLmNoPqRsTuV" \
  -H "authorization: Bearer $ANTHROPIC_AUTH_TOKEN" \
  -H "anthropic-version: 2026-10-21" \
  -H "anthropic-beta: user-profiles-search-2026-08-30"
```

Here `ANTHROPIC_AUTH_TOKEN` holds the service account's access token; set it only where cURL runs, since the SDK and CLI would use it in place of federation.